Two copies of the same month's Claude Enterprise spending may disagree: an older saved report shows one total for November or December 2026, and a fresh request shows a larger one. The fix is to fetch both months once more and overwrite the stored rows. The gap does not come from added charges. It traces to a timing change in Claude Enterprise cost and usage reports on December 22, 2026, when certain costs began appearing before the month closed.